After hearing that the company's Claude rollout uses an installer made for closed networks, a network engineer named Samuel drafts a rule that blocks all outbound traffic from the Linux development server. He reasons that everything arrives through the developers' laptops.

That rule is too strict. With the offline installer for Claude Desktop on third-party (3P), the app uploads the remote server and the Claude Code engine to a Linux host over the SSH connection, so the host doesn't need `downloads.claude.ai` for setup. The host of an SSH remote session still has to reach the organization's inference endpoint. If an OTLP collector is configured, the host has to reach that as well.

Samuel revises the draft. It keeps `downloads.claude.ai` blocked, allows the server to reach the inference endpoint, and adds the OTLP collector because his company has configured one.